**Exercise: find five faults in a Claude Platform OAuth request body**

The draft below is meant for the pushed authorization request (PAR) endpoint of Claude Platform OAuth (beta). The client is confidential and uses a client secret. Its registered redirect URI is `https://app.example.com/callback`, and the user profile was archived last week.

```json
{
  "response_type": "code",
  "redirect_uri": "https://app.example.com/callback/v2",
  "scope": "offline_access",
  "state": "<random single-use value>",
  "code_challenge": "<challenge>",
  "code_challenge_method": "S256",
  "connection_type": "organization_shared",
  "user_profile_id": "<archived profile ID>",
  "client_secret": "<secret>"
}
```

**Solution**

1. `redirect_uri` differs from the registered URI, and only an exact match works.
2. `scope` must be `billing:attribution` or `billing:attribution offline_access`.
3. `connection_auth_target` is missing. Its value is always `platform`, which routes the connection's requests to the OAuth app's owner.
4. `user_profile_id` must name a profile that isn't archived, one that represents the customer inside the developer's own organization.
5. `client_id` is absent. It belongs in the body with a secret, and it is still required when a client assertion is used.

**What was already right**

The other three fixed values are correct: `code`, `S256` and `organization_shared`, the last of which has an administrator approve for a whole organization. Using `client_secret` is also valid. It replaces the pair `client_assertion` and `client_assertion_type` (`urn:ietf:params:oauth:client-assertion-type:jwt-bearer`) at the PAR, token and revocation endpoints.

**What the placeholders hide**

Check these by hand: `state` and `redirect_uri` each stay within 2,048 characters, and `code_challenge` is `BASE64URL(SHA256(code_verifier))` with no padding, computed from a `code_verifier` of 43 to 128 characters.